`module/cms-setup/README.md` describes how to check the files of the Terraform module for Enterprise Frontier Safeguards (EFS, beta) buckets. The Anthropic account team sends this module once an organization is approved as an EFS platform, serving its own customers on Claude models on Google Cloud (Google managed). Unpack the download first:

```bash
mkdir module && tar -xf download.tar -C module
```

Then check the unpacked files as the README directs.